**Q: Which states don't publish Medicaid policy as PDFs, and what does the fraud-detection skill do with them?**

REFERENCE-DATA.md, in the fraud-detection skill of Anthropic's anthropics/healthcare repository, lists two such groups. Maine, Arkansas and Missouri publish DOCX files. Those are fetched with `curl` and then converted with either `pandoc` or this command:

```
libreoffice --convert-to txt
```

The second group is OH, MD, OR, OK, MT and RI, whose Medicaid rule chapters exist only as HTML, with no PDFs at all. For those six states there is no PDF to look for, so the instruction is to save the rendered text of the page.